**Q: I'm new to Metaview and was poking around its Claude plugin page. Is there anything in there for working with fields or reports, or would I be looking in the wrong place?**

There are tools for both. Among the 16 tools on the Claude marketplace listing for Metaview, a recruiting platform, three are field tools and two are report tools.

The field tools are:

```
list_fields
list_field_values
create_ai_field
```

The report tools are:

```
create_report
search_reports
```

Each group contains one tool whose name starts with "create", namely `create_ai_field` and `create_report`. The remaining three are named for listing or searching: `list_fields`, `list_field_values` and `search_reports`.